**My teammate wants to ship a config change to our self-hosted Claude Managed Agents servers today and upgrade them next week. The change sets `store.model_request_retention_days` to `0`. Any problem with that order?**

Yes, it's backwards. An earlier release of the server fails to start with that setting, so a server that hasn't been upgraded won't come back up after a restart. Use this sequence:

1. Upgrade every server to the latest release.
2. Set `store.model_request_retention_days` to `0`.
3. Restart your servers.

Be sure that you both want the result. The value `0` stops the records that the server keeps of each model reply and permanently deletes them from the database, after which the server can't find the session behind a reply.